An event loop that waits for an end-of-turn event never gets one if the turn finished while the client was disconnected. For that reason, a C# client reconnecting to a Claude Managed Agents session (beta) checks the status and the history before it reads the new stream. It quits if the newest status event is an idle that isn't `requires_action` and neither a `user.message` nor a `user.define_outcome` came afterwards. It also quits when the session's status is `terminated`.